For data handling, Claude Platform data residency (the geographic controls over inference and storage) has two statuses. Under HIPAA, the status is Eligible. Under zero data retention, the status is also Eligible, but restrictions apply to Covered Models. A single endpoint is listed as applicable: `/v1/messages` with `inference_geo`, the Messages API parameter that selects `"us"` or `"global"` inference on supported models.